Education features in Claude for Education are selected and configured by the university's administrators after they get started with the plan. Admins, Owners, and Primary Owners decide which ones they would like to use and set them up in the account. The features include project visibility and sharing, connectors, which extend Claude's capabilities, and web search.